`AI_AGENT` is an environment variable that Claude Code sets for the subprocesses it starts. Claude Code, Anthropic's agentic coding tool for the terminal, began setting it in version 2.1.120. The stated purpose is attribution: with `AI_AGENT` present in the subprocess environment, the `gh` command-line tool can attribute its traffic to Claude Code.